The `group_updated` activity, returned by the Claude Compliance API endpoint `GET /v1/compliance/activities`, shows that a group was updated. The update can come from an RBAC (role-based access control) admin or from SCIM provisioning, and both paths use this same activity type. Its `group_id` string is the tagged ID of the group that was updated. The activity also has an `actor` field and optional `id` and `created_at` fields.